The effort levels `low`, `medium`, `high` and `xhigh` gave Claude Opus 5.5 four different cost and score positions on Anthropic's SWE-bench Pro subset. Effort is the Claude Platform setting that exchanges cost for intelligence, and `high` served as the reference point. At `medium`, the model's default, cost per task was about 70% of `high` and the score was about 2.5 points lower. At `low`, cost was about a third and the score about 8 points lower. At `xhigh`, cost was 2.5 times `high` for about 1.4 extra points. Anthropic derived these ratios from unrounded costs.